**I'm writing a parser for the organization member list. Does the Claude API return a plain array of users?**

It returns an object that wraps the array. A response from the List Users endpoint (`GET /v1/organizations/users`) has four top-level fields. `data` is an array of `OrganizationUser` objects, one per member. `first_id` and `last_id` hold the first and last IDs in that array, and each is a string or null, so your parser must allow null. `has_more` is a boolean that says whether more results exist in the requested page direction.

```json
{
  "data": [
    {
      "id": "user_01WxYzAbCdEfGhJkMnPqRsTu",
      "added_at": "2024-10-30T23:58:27.427722Z",
      "email": "user@example.com",
      "name": "Jane Doe",
      "role": "admin",
      "type": "user"
    }
  ],
  "first_id": "first_id",
  "has_more": true,
  "last_id": "last_id"
}
```